Some Claude API requests have no person waiting on the response. Tuning such traffic for speed targets the wrong quantity, because a shorter wait benefits no one. A developer who brings this workload to `/claude-api latency-optimize` is told plainly that nobody waits on it and is redirected. The two destinations are Batch Processing on Claude Platform and the `cost-optimize` subcommand of the `/claude-api` skill.